A support team lead hears that yesterday's conversation between one of his agents and a longtime customer went badly. He wasn't on the line, and he wants an assessment that considers the customer's history along with what was said.

One of the seven skills in the Endgame plugin for Claude, `call-review`, is built for this. The plugin's marketplace listing says the skill reviews customer, prospect, partner, renewal, implementation, support or sales calls, so a support call is within its scope. The review uses transcripts, recordings, summaries, CRM (customer relationship management) and account context, which covers both the conversation and the account around it.

The listing says to use the skill when the user asks for a call review. After adding the Endgame plugin to Claude, the team lead asks for a call review and names yesterday's support call.